Some bugs bother only a handful of users and sit in the backlog because finding them costs too much time. A quality assurance manager at a bank would like evidence that cheaper investigation changes this. Anthropic's December 17, 2026 article reported such a result for MIRA, T-Mobile's Claude-powered system for investigating customer issues. For straightforward API failures, MIRA cut the time it takes to find the root cause by more than half; that figure was given for this class of failure only. The article added that issues affecting only a small number of people can be particularly difficult to track down. By reducing the time and effort an investigation requires, MIRA helps T-Mobile engineers address more issues, including problems that might otherwise be difficult to prioritize or diagnose.